A contract-drafting assistant marks each new user turn with `cache_control`, a prompt caching breakpoint. All goes well until the app restarts a long conversation with new instructions, and the request fails with a 400 error about too many `cache_control` blocks. The app uses the SDK helper for message threads (Claude API beta, header `message-threads-2026-08-12`) and restarted from `thread.params`, which holds the helper's fields and full conversation.

A thread started from the params sends every message as you gave it, with its `cache_control` breakpoints included. Breakpoints that accumulated across many turns therefore go out together, and the limit is 4. This differs from a replay or a fork's first turn, where the helper leaves out the breakpoints of earlier turns. Before creating the new helper from the params, remove enough breakpoints to stay within 4.